Collecting Claude's answer in one string and its reasoning summary in another is straightforward with the Anthropic Python SDK. Both kinds of content reach the application through `content_block_delta` events on a Claude API stream that requests `display: "summarized"`, but under different field names:

```python
summary, answer = "", ""
for event in stream:
    if event.type == "content_block_delta":
        delta = event.delta
        if delta.type == "thinking_delta":
            summary += delta.thinking
        elif delta.type == "text_delta":
            answer += delta.text
```

With `stream` opened by `client.messages.stream`, the value that sorts each piece is `delta.type`, either `thinking_delta` or `text_delta`.